**Approval before changes to Jobber records**

Reviewing and approving a change before it is made is part of how one Claude marketplace plugin describes its handling of business data. The same listing says users can both ask questions and act, and it names the ground covered: their schedule, payments, invoices, jobs, quotes, and clients. These claims come from the marketplace page for the Jobber plugin, which brings context from a user's Jobber account into Claude.